**`subagents` and the caller's domain lists**

`subagents` holds a `predefined_agents` list that names agents for a Claude Managed Agents (beta) multiagent session. When one of those agents uses `web_search` or `web_fetch`, its own `allowed_domains` and `blocked_domains` are only one of three sources of restriction. The current lists of the agent that the session runs bind it as well, and so do the lists of any agent that called it. All three sets are enforced simultaneously, so the calling chain affects which hosts the thread can reach.